**Other cases the Claude Code worktree sweep skips**

Claude Code's periodic worktree sweep removes old subagent and background-session git worktrees. Besides keeping worktrees that hold work, it leaves one alone when a checked-out submodule in it has changed or untracked files, or when Claude Code can't inspect its submodules; this submodule check requires Claude Code v2.1.274 or later. The sweep also keeps a worktree when one of the git config errors that block worktree creation applies, and when you created the worktree yourself with `git worktree add` outside `.claude/worktrees/`.